Network rules and extra packages are yours to choose, while the operational work belongs to Anthropic. That work covers mounting files and GitHub repositories, placing memory stores at `/mnt/memory/`, and managing the lifecycle of the sandbox where the agent's code executes. No hosts need to be run on your side. In Claude Managed Agents (beta), this division of labor describes the cloud environment, and the network rules you pick are set on that environment.